Jonah maintains CI pipelines, so the word "workflow" appears in half the prompts he types into Claude Code. It used to set off the workflow prompt keyword even when he was only describing a file. He also wants to report a problem and finds that he can't submit an empty report.

Claude Code 2.1.178 explains both. The workflow prompt keyword now triggers only on explicit phrases like "run a workflow" or "workflow:", not on any mention of the word, and it uses a purple shimmer highlight. Jonah can write about his CI workflow in passing without activating it, then use an explicit phrase when he means to. As for reporting, `/bug` now requires a description before submitting. It also no longer uses model-refusal text as the GitHub issue title.